Permanent file loss is possible when a Kubernetes deployment of self-hosted Claude Managed Agents upgrades from release 0.16.0 or an earlier one. The files at stake belong to sessions that were deleted or that a restore lost. Before the old release stops, use Kubernetes tooling of your own to copy what you need from each such session's `/workspace` volume, which is what the upgrade can delete.